A sales enablement coordinator has built several playlists of product demos in Zoom and wants them to appear in the channel for new hires, with outdated ones taken out each quarter. The developer helping her needs calls that deal with one channel's set of playlists.

The Zoom Video Management API has a path nested under the channel for this. According to the endpoint inventory in the Zoom plugin, a partner-built Claude plugin in Anthropic's knowledge-work-plugins repository, it takes three methods:

```
GET    /video_management/channels/{channelId}/playlists   # ListChannelPlaylists
POST   /video_management/channels/{channelId}/playlists   # AddChannelPlaylists
DELETE /video_management/channels/{channelId}/playlists   # DeleteChannelPlaylists
```

GET lists the channel's playlists, POST adds playlists to the channel, and DELETE deletes channel playlists. Although the path starts with a channel, the three operations are filed under the Playlists tag, beside the separate `/video_management/playlists` calls that list and create playlists themselves.